**Bash tool restart request and the expected response**

`{"restart": true}` is an input that Claude can send to the Claude API bash tool (`bash_20250124`) in place of a command:

```json
{
  "restart": true
}
```

The application handles it in sequence. First it kills the shell process that has been serving the session. Next it starts a replacement bash process. Finally it returns a `tool_result` block to Claude confirming that the restart took place.